Ravi is building a tool that pulls meeting notes from Confluence Cloud, edits them and writes them back. He requested the page body in the `atlas_doc_format` representation, but his `jq` filters can't reach inside it, because the content arrives as one long piece of text.

The confluence-api skill's endpoint reference, in Anthropic's claude-tag-plugins repository, explains that `atlas_doc_format.value` is a nested JSON string: JSON stored as a string within the JSON response. It has to be converted in each direction. On read, Ravi parses it:

```
jq '.body.atlas_doc_format.value | fromjson'
```

On write, he turns the document back into a string:

```
jq -n '{representation:"atlas_doc_format", value: ($adf | tojson)}'
```

In the second command, `$adf` is the variable holding his edited document, and the output is the `representation` and `value` pair that a page body takes.